# Troubleshooting: an allow rule matches, but Claude Code auto mode still stops

**Symptom.** You added an allow rule, yet Claude Code in auto mode (the permission mode where a classifier model reviews actions for you) still prompts, reviews, or blocks the action.

**Cause.** Rules normally resolve an action immediately, but several cases override a matching allow rule.

| What Claude tried | What happens despite the allow rule |
| :- | :- |
| Writing to a protected path | The classifier reviews it. If the path is the file a symlinked settings file points to, you can be prompted instead. |
| Writing to an unprotected path that the symlink check resolves to a protected one | You are prompted. |
| A recognized `rm` or `rmdir` critical-path removal | No allow rule approves it. |
| Calling an MCP tool marked `requiresUserInteraction` | You are prompted directly. |
| Calling a connector tool your organization set to `ask` | You are prompted, in sessions where that setting reaches Claude Code. |
| Reading from a network path | You are prompted. |
| The first file transfer from your computer to a connector | You are prompted once per connector, except for Google Drive, Gmail, and Microsoft 365. Classifier approval doesn't remove this prompt either. |
| A shell command carrying per-command allowed domains | The classifier reviews it, since a rule approves the command and not its hosts. |
| A Claude in Chrome browser action | The classifier can review it. |

**What to do.** Broadening the rule won't change these outcomes, so answer the prompt when one appears. Leaving auto mode doesn't avoid the Claude in Chrome case: the classifier can review an allow-matched browser action in Manual, `acceptEdits`, and `dontAsk` modes too.